**A mode that is missing from the selector**

Daisuke runs throwaway refactoring experiments inside a sandbox that has no internet access. He has heard of a mode that skips permission checks, but when he opens the mode selector in the Claude Code VS Code extension, it is not among the choices.

That mode is Bypass permissions, and the extension leaves it out of the selector until one setting is enabled. The setting is `claudeCode.allowDangerouslySkipPermissions`, and its default is `false`. Daisuke searches VS Code's settings for that full name and turns it on, which adds Bypass permissions to the mode selector.

Use this setting only in sandboxes with no internet access. Daisuke's sandbox meets that condition, but his everyday, internet-connected laptop does not. The same setting must also be on before `claudeCode.initialPermissionMode` can start new conversations in `bypassPermissions`.